**"Read the neighbours' tasks" after a merge**

"Read the neighbours' tasks" is a check in the merge step of Anthropic's single-agent-loop-kit, needed because the merged agent holds both tool sets. Tasks that used to need only one of the pair should not get slower or start making calls they do not need. Agents that ran before or after the pair should still get what they were given before. In the output of the `compare.py` comparison, "Paths that changed" lists the tasks whose route moved.